Searching ClickUp spaces, getting information about a list and updating that information are three operations matched by the tool names `searchSpaces`, `getListInfo` and `updateListInfo`. This group sits beside tools for tasks, comments, documents and time tracking. The product that supplies them is the ClickUp plugin, found in the Claude marketplace on claude.com.